# How to turn a working Claude Code prompt into a team habit

The Claude Code prompt library supplies copy-paste prompts sorted by task and role, for exploring unfamiliar ways of working or for moments when you don't know how to begin. Its entries are meant to be adapted, not followed as scripts. After one of them works for your project, the next step is making it repeatable, which has two parts.

**1. Adapt a prompt until it works.** Copy an entry into Claude Code, swap in your own file names and numbers, and send it. For example:

```text
commit these changes with a message that summarizes what I did
```

**2. Save it as a skill.** A prompt saved as a skill can be run by anyone on your team as a `/command`. You can ask Claude Code to build the skill for you:

```text
create a /precommit skill for this project that runs the linter and tests, then drafts a commit message
```

Teammates then run `/precommit` without retyping the request.

**3. Record the conventions in CLAUDE.md.** While working, Claude picks up your project's conventions. Writing them into the CLAUDE.md file gives every Claude Code session that context from the start, so Claude does not have to relearn it. A prompt for the end of a session helps collect them:

```text
summarize what we did this session and suggest what to add to CLAUDE.md
```

The two parts do different jobs. A skill holds a task that someone chooses to run, and CLAUDE.md holds context that each session begins with.